Ravi, an engineering manager, wrote careful standard answers for #ask-platform. Then Claude replied to a post about a hiring decision that nobody had tagged it on, a topic Ravi wanted a person to handle. He had assumed that an untagged message would be left alone.

Claude Tag reads a Slack channel's untagged messages and replies to some of them on its own. For that reason, triage guidance should name the cases to leave alone as explicitly as it gives the answers. The guidance belongs in the **Channel instructions** field on the channel's Configure page. Ravi adds lines like these beside his standard answers:

```text
Leave these alone; the team answers them itself: hiring questions, headcount questions, and requests to change the roadmap.
```

After saving, he checks the change in a fresh thread, since threads underway keep their original instructions.